**Typed exceptions in the Claude API SDKs**

A failed Claude API request can be classified by reading the error message or by checking the class of the exception. The second way is the one to use. Each SDK maps each HTTP status code to its own exception class, so code should always catch those typed classes and not match strings in messages.

The Python and TypeScript SDKs share one set of names. Python exposes them on `anthropic` (`anthropic.RateLimitError`) and TypeScript on `Anthropic` (`Anthropic.RateLimitError`).

| Condition | Class |
|---|---|
| 400 | `BadRequestError` |
| 401 | `AuthenticationError` |
| 403 | `PermissionDeniedError` |
| 404 | `NotFoundError` |
| 422 | `UnprocessableEntityError` |
| 429 | `RateLimitError` |
| 500 and above | `InternalServerError` |
| Network failure | `APIConnectionError` |

The two SDKs differ in their base classes, the general classes from which the specific ones inherit. Both have `APIError`. Of the two, only Python also has `APIStatusError`, so TypeScript code that refers to `Anthropic.APIStatusError` names a class that is not there.

That difference shapes how each language ends its handler chain. Python follows its specific clauses with `anthropic.APIStatusError` for any other non-2xx response and then `anthropic.APIConnectionError`. TypeScript finishes on `APIError`, and because its `APIConnectionError` is a subclass of `APIError`, the network check has to come earlier. The TypeScript `instanceof` order is `Anthropic.NotFoundError`, `RateLimitError`, `APIConnectionError`, `APIError`.